**Litmus MCP: what the plugin is**

Litmus MCP is a plugin listed on the Claude marketplace at claude.com/marketplace/plugins/litmus-mcp. Its one-line description reads: "Connect Claude to Litmus Edge industrial devices through your Litmus MCP Server." The connection passes through a server that belongs to the user, who runs it on their own network. The listing presents the plugin as a way for Claude to get access to the user's Litmus Edge deployment.